Franchise managers at a bakery chain keep attaching last year's price sheets on claude.ai. The developer's server blocks them, and he'd like the refusal to say what's wrong and where the current sheet lives.

File checks (Inference hooks, beta for Claude Enterprise) give him two pieces of text. After the organization's AI security server denies a file, the member usually sees the server's `deny_reason` followed by the organization's custom blocked prompt message. The `deny_reason` suits the specific problem, such as an expired price sheet, and the custom message suits standing directions.

He can't count on every manager reading it, because some screens and older versions of the apps can show a general error or no text. The refused file isn't sent, and the manager might need to remove it before sending what they typed, which is worth explaining in the franchise handbook too.